**If scope and role disagree, does the bigger one win?** Say an Anthropic federation rule has a broad `oauth_scope` but the service account it targets has a modest role. What can the token do on the Claude API?

Only what both allow. A token is limited by the rule's `oauth_scope` and by the service account's `organization_role`, so widening one of them doesn't get past the other. The service account is just an identity. Its abilities come from its workspace memberships and from the federation rules that target it. In the Anthropic Terraform provider, `organization_role` is an optional argument that sets the account's role in the organization, and leaving it out gives `developer`. An `org:admin` rule aimed at such a default account therefore can't manage organization resources.